# Code review: a script that overstates what a Claude Enterprise sign-out proved

This Python script calls the beta Admin API sign-out endpoint for a Claude Enterprise member and writes one line to an incident ticket.

```python
client = anthropic.Anthropic()

user = client.beta.organization.users.sign_out("user_01AbCdEfGhIjKlMnOpQrSt")

print(f"{user.id}: all access and activity stopped")
```

The call is correct, but the message claims more than a 200 response shows.

**App tokens can lag.** OAuth tokens issued for this organization end whichever app holds them, Claude Code and third-party apps included, and those apps must sign in again. A token almost always fails immediately, yet the upper bound is one hour.

**Two steps are unconfirmed.** The request clears the record of browsers that skip Claude's two-step verification and removes push-notification registrations for phones, desktop apps, and browsers. A 200 vouches for neither. The push removal is asynchronous, usually finishing within a minute and rarely later.

**Cloud work continues.** Claude Code cloud sessions keep running, on Anthropic's infrastructure or in self-hosted environments, although work in progress or starting soon after can fail. Routines triggered by a schedule or by GitHub events go on starting new sessions.

**A sign-in can slip through.** One already under way can finish during the request or up to 5 minutes later. Resend if the audit log export or the Activity Feed shows a later sign-in. Sign-ins to apps such as Claude Code aren't recorded there, so resend after 5 minutes if the person was signing in to one.

**Requested change.** Print "sign-out completed" and add the follow-up call. Repeating is safe: it ends any session, trusted device, or OAuth token gained since the first request, and returns 200 even when nothing is left to end.